**Administrator briefing: approvals that remain after a Claude Code rollout**

Teams that adopt a hands-off permission mode, the setting that decides what Claude does without asking, should expect some approvals to remain. No Claude Code mode, including `bypassPermissions`, auto-approves the first three groups below.

**Interaction and connectors.** `AskUserQuestion` and MCP tools marked `requiresUserInteraction` require the user. The first file transfer from a computer to each supporting connector also isn't auto-approved, unless the connector is Google Drive, Gmail, or Microsoft 365. The cross-session messaging safeguards and MCP event subscriptions belong here too.

**Removals.** Recognized critical-path removals with `rm` or `rmdir`, and Bash commands flagged `Dangerous rm operation not ruled out`, aren't auto-approved, apart from the ones decided by the classifier model that auto mode uses. An allow rule can't approve a critical-path removal, and a `PreToolUse` hook `"allow"` can't either. Some removals in inline scripts can be approved by the sandbox's auto-allow mode, and `bypassPermissions` lets you turn off the dangerous `rm` prompt.

**PowerShell.** A command flagged `could not fully check your permission rules` isn't auto-approved. Users should approve it if they trust it and ask Claude for a reworded command if Claude Code denies it.

**Gateways in auto mode.** Suppose `permissions.blockReadsOutsideWorkingDirectories` (v2.1.257 or later) is on and traffic goes through a cloud provider, an LLM gateway or proxy, or a Claude apps gateway, or there is no server-side review. Users can then still be prompted for file-reading commands and for commands that the shell parser can't trace. For the classifier to review a recognized file-reading command instead, the command must run in a sandbox that enforces the read block, and `sandbox.autoAllowBashIfSandboxed` must be `true` in user settings, managed settings, or settings passed with `--settings`.